**I operate a Claude apps gateway. Which misconfigurations does it warn about at startup after the 2.1.319 update?**

Among the startup warnings that Claude Code 2.1.319 added to the Claude apps gateway, three concern upstreams and the environment:

1. Upstreams that mix AWS GovCloud with other upstreams.
2. Base URL variables in the gateway's environment.
3. Managed settings that name an Amazon Bedrock guardrail in a header while no `bedrock` upstream sets a `guardrail`.

The third appears as a start-up log warning and needs both conditions. The gateway doesn't forward that header, so check whether a `bedrock` upstream sets `guardrail` if you see it.